**Q: How does "unsupported tool content" get into a Claude Code session file in the first place? And does Claude Code always scrub it on load?**

It gets there when something other than the Anthropic API answered in the API's format. The typical case is a third-party proxy, set through the `ANTHROPIC_BASE_URL` environment variable, that translates another provider's tool calls. Those translated calls end up saved in the session.

Scrubbing isn't unconditional. Claude Code (v2.1.246 and later) removes the content only when the session connects directly to the Anthropic API, leaving `[Unsupported tool content removed]` where it sat between two thinking blocks. If the session runs through a proxy or on another provider, Claude Code loads the saved history unchanged.